BillingMart's MCP server, offered as a plugin in the Claude marketplace, connects Claude to a user's BillingMart workspace. Once the connection is in place, the user can manage billing and business records through natural language, asking Claude in ordinary words for things such as a draft invoice or a client lookup.